Kubernetes operators who want Claude to reach their MCP servers through a tunnel do not have to assemble the tunnel components one by one. One Helm release brings up all of them inside one Deployment, connected to either a new tunnel or one made earlier in the Claude Console. Access comes first, because MCP tunnels on Claude Platform are in research preview and must be requested through the form at claude.com/form/mcp-tunnels. The chart that does the installation is Anthropic's, and Helm pulls it from this reference:

```text
oci://us-docker.pkg.dev/anthropic-public-registry/charts/mcp-tunnel
```